Cache reads that shrink or vanish midway through a Claude Messages API conversation may trace back to a setting rather than to the message content. One request option influences how the prompt is rendered, so a new value partway through can invalidate all or part of what was cached. That option is the top-level effort, and a mid-conversation change to it is a candidate invalidator to examine.